**I run large overnight jobs at batch rates on Claude Fable 5.1. What would the per-token numbers look like on 5.2?**

They drop. All figures below are input / output per MTok (million tokens):

| Model | Standard | Batch |
|---|---|---|
| Claude Fable 5.2 | $8 / $40 | $4 / $20 |
| Claude Fable 5.1 | $10 / $50 | $5 / $25 |

Your batch jobs would go from $5 / $25 to $4 / $20. The two models use the same tokenizer, so the rates compare directly.

The standard rates carry across the tier. Claude Mythos 5.2 costs the same $8 / $40 as Claude Fable 5.2, while Claude Mythos 5.1, Claude Fable 5 and Claude Mythos 5 all sit at $10 / $50. The Mythos models are available only to verified organizations.